`claude_code_self_hosted_orchestrator_session_queue_wait_seconds` is a histogram of the seconds each session waited in the queue before the Claude Code self-hosted orchestrator claimed it for spawn. It is the series to use for p50/p99 queue-time alerting, and pre-warming spawns aren't sampled. A companion histogram, `claude_code_self_hosted_orchestrator_session_queue_wait_by_reason_seconds{reason}`, splits queue waits by spawn reason, such as `resumed`, and requires Claude Code v2.1.328 or later. The orchestrator is the optional process that starts runners as sessions queue; self-hosted environments are in public beta on Team and Enterprise plans.